`prefix_mismatch_behavior` might not clear the Claude API's 400 error stating that `thinking` or `redacted_thinking` blocks cannot be modified. That error arises when thinking blocks in the request don't match what the API returned. It is a separate failure from the prefix check, whose error message says that a block is bound to a different conversation.